**Q: Where do I switch on Owner-level admin rights for a custom role in Claude Enterprise?**

The setting is called Owner access, and it has been in beta on Claude Enterprise since its announcement on October 20, 2026. Go to Organization settings > Roles, open the role, and turn on Owner access on its Permissions tab. People in that role's groups then get full admin access, and the rest of the role's limits, such as which models, connectors, and features they can use, stay in force. The setting applies to members whose role is set to Custom, and it doesn't extend to what only the Primary Owner can do.